**`onMyUserContextChange` and `onMyMediaChange` (Zoom Apps SDK)**

`onMyUserContextChange` and `onMyMediaChange` are the two user events in the Zoom Apps SDK events reference, and both concern the current user. `onMyUserContextChange` fires on context changes such as role, name or mute status, and provides `role` and `screenName`. `onMyMediaChange` fires when audio or video status changes, and provides `audio` and `video` objects.

```javascript
zoomSdk.addEventListener('onMyUserContextChange', (event) => {
  const { role, screenName } = event;
});

zoomSdk.addEventListener('onMyMediaChange', (event) => {
  const { audio, video } = event;
  // audio: { muted: true/false }
  // video: { started: true/false }
});
```